While auditing a Model Context Protocol (MCP) client, a technical writer found two labels on aging features. One was called deprecated and another soft-deprecated, so she sorted them into separate urgency lists.

SEP-2596, MCP's feature lifecycle policy (created 2026-04-17), merged those labels into one defined meaning. It classified both cases as Deprecated: the HTTP+SSE transport, and the `includeContext` values `"thisServer"` and `"allServers"` of `sampling/createMessage`. Both were seeded into the deprecated registry, the page listing outgoing features. Since the decisions predated the policy, the requirements for a deprecation SEP (the proposal that retires a feature) were not applied retroactively.

One list headed Deprecated is enough for her audit. The grandfathering covers only features already described as deprecated on the date SEP-2596 reached Final. Every later deprecation follows the full procedure, and removing the grandfathered features follows the normal removal rules without exception.